**When each endpoint type fits**

The global endpoint of Claude Models on Google Cloud (Google managed) suits workloads that want maximum availability and have flexible data residency. The multi-region endpoints, `"us"` and `"eu"`, suit workloads that need data residency within a broad geography along with higher availability than a single region provides. Regional endpoints suit single-region data residency or strict compliance mandates. That last option carries a limit: regional endpoints serve only Claude Sonnet 4.6 and earlier models.